**When Claude Tag's guest check fails for a moment**

Claude looks for guest accounts in a Slack channel before answering there, using a guest-policy lookup and a Slack membership check. If one of those has a brief failure, Claude can't tell whether a guest would see its response, so it holds the response back. No setting is at fault, and the first step is simply another mention, which normally goes through. Members recognize this situation by the reply "Couldn't check this channel just now. Please try again in a moment."